**Q: Am I right that Anthropic's clinical trial protocol skill starts the ClinicalTrials.gov results clock at the primary completion date, with one year to post?**

Correct. According to the clinical-trial-protocol skill in Anthropic's life-sciences repository, results are posted on ClinicalTrials.gov per 42 CFR Part 11 within 1 year of the primary completion date. The skill qualifies this with "if applicable," so it does not claim the rule covers every trial.

The posted results include participant flow, baseline characteristics, primary and secondary outcome measures, and adverse events. This deadline is separate from the skill's target for the primary manuscript, which is within 12 months of study completion. Both appear in protocol Section 10.11, Publication and Data Sharing Policy.